Open items, in the `oncall-handoff` report template of Anthropic's claude-tag-oncall plugin, lists one line per item with the most urgent first. Each line has this form:

```
- `<item>` — `<next step, imperative>` — `<who, plain-text name/team>` — `<thread link>`
```

The link points to the Slack thread where the item was handled, plus the incident channel when one exists. Items carried forward from an earlier report are marked "(carried, still open)" or "(carried, dormant — unchanged since `<date>`)". When there is no previous report, those markers are omitted.